**Q: I've reviewed plenty of data packs with broken totals. What accuracy tests does a workbook built with the datapack-builder skill have to pass before delivery?**

The final delivery checklist of the datapack-builder skill (investment-banking plugin, Anthropic's financial-services GitHub repository) includes a group of data accuracy items. All numbers must trace to a source, which can be a document, a URL or a data server, and references such as page numbers or URLs must be documented for key figures. All calculations must be formula-based, with no hardcoded calculated values. Subtotals and totals must be verified. The balance sheet must balance, so that Assets = Liabilities + Equity. The Excel workbook must also be free of #REF!, #VALUE! and #DIV/0! errors.